**Cloudinary connector: search and relation tools**

The Cloudinary connector for Claude includes two tools for searching assets and two for relations between assets. The search pair is `search-assets` and `visual-search-assets`. The relation pair is `create-asset-relations` and `delete-asset-relations`. Folder search has its own tool, `search-folders`, listed apart from the two asset search tools on the connector's page in the Claude marketplace.